Can a Claude agent that reasons between tool calls, such as the stock-lookup agent in Anthropic's inventory tutorial, be used under zero data retention? The answer is yes, with an exception to check: Covered Models are subject to restrictions. On Claude Platform this status appears as ZDR eligibility, and for thinking across tool calls its value is "eligible," accompanied by the note about Covered Models.